New connections are blocked while old ones linger for a short time: that is the behavior to plan for when cutting off a leaked credential on a Claude Enterprise MCP tunnel. The lingering connections normally close within about 5 minutes. If Anthropic's token check is having an outage, they close within 1 hour. The leak response continues without waiting for them to end. These timings describe a revoked connect token.